**Q: New to self-hosting Claude Code. I heard the server can send auto mode rules along with a session. What kinds of rules, and are they all restrictions?**

Not all of them restrict. Anthropic's control plane can send three rule lists for the auto mode classifier with a session and ask your self-hosted runner to apply them. Some entries may have been written by an admin of your organization.

- `environment`: an entry can lead the classifier to allow more or to allow less.
- `soft_deny`: an entry blocks an action, unless the user explicitly asked for it or an `allow` exception covers it.
- `allow`: these are the exceptions to `soft_deny` entries.

The runner flag `--server-auto-mode-lists` (Claude Code v2.1.295 or later) selects which lists reach sessions. Self-hosted environments are in public beta on Team and Enterprise plans.